A nurse on twelve-hour shifts tallies glasses of water on a sticky note and loses the note by noon. She would like a counter she can see the moment she looks at her iPhone's Home Screen.

Claude for iOS can make one for her. She asks Claude in a chat to make a widget, for example "Make me a water tracker widget," and then adds the result to the Home Screen of her iPhone or iPad. These custom widgets are in beta on the Pro, Max, and Ultra plans, so she needs one of those plans. They also require the latest Claude app and iOS 26.4 or iPadOS 26.4 or later.

Custom widgets are separate from the Claude widget that starts a new chat, dictation, or a photo. That one is a way into the app, while a custom widget is something Claude makes at her request.